**Releasing both toolset instances, by language**

Once a combined web-and-desktop run is over, the browser instance and the computer instance of Claude's beta SDK toolsets both get cleaned up, and the code for that depends on the language. TypeScript closes the pair together after the loop:

```typescript
try {
  // tool runner loop with tools: [browser, desktop]
} finally {
  await Promise.all([browser.close(), desktop.close()]);
}
```

Python takes a different route. Rather than calling `close()` in a `finally` block, the Python version opens the two instances together in one `with (...)` block.